Privileged strategy should stay out of the subject line of a cease-and-desist letter, which should also be short, along the lines of `Re: Unauthorized use of [MARK] (US Reg. No. [•])`. Next comes an opening that says who is sending the letter, which right is at issue, what registration covers it (if any), and the fact of the letter itself. These two instructions are items 3 and 4 of the draft structure that Claude is told to follow in the `cease-desist` skill of Anthropic's ip-legal plugin, published in the claude-for-legal repository.